**Worked example: testing URLs against `serverUrl` patterns in Claude Code**

A `serverUrl` entry in Claude Code's `allowedMcpServers` or `deniedMcpServers` list identifies a remote (HTTP or SSE) MCP server by an exact URL or a pattern with `*` wildcards. These cases work through the matching rules.

*Pattern `https://Mcp.Example.com/*`, server at `https://mcp.example.com/api`.* This matches. Hostnames are compared without regard to case, and a trailing FQDN dot is ignored. Paths get no such leniency and remain case-sensitive.

*Pattern `https://mcp.example.com`, server at `https://mcp.example.com/api`.* This matches too. A pattern without a path accepts any path, which makes it equivalent to `https://mcp.example.com/*`.

*Pattern `https://mcp.example.com/*`, server at `https://mcp.example.com:8443/api`.* No match. When the pattern has no port and the hostname is written out in full, only the scheme's default port qualifies: 443 for `https`, 80 for `http`. Writing `https://mcp.example.com:8443/*` covers port 8443 alone, and `https://mcp.example.com:*/*` covers every port, 443 included.

*Pattern `https://*.example.com/*`, server at `https://mcp.example.com:8443/api`.* This matches. A `*` inside the hostname changes the default, so a pattern with no port covers all ports, here for any subdomain of `example.com`.

*Pattern `*://mcp.example.com/*`, server at `http://mcp.example.com/api`.* This matches, because `*` may stand for the whole scheme. The hostname is still written in full, however, so each scheme is accepted only on its default port, and `http://mcp.example.com:8080/api` is not covered.

*Pattern `http://localhost:*/*`, server at `http://localhost:3000/mcp`.* This matches, as the pattern allows any port on localhost.